**Roll back** puts an earlier version of an uploaded Cowork plugin back in use. It applies when your organization deploys Claude Desktop with its own model provider. In that setup, replacing or editing a plugin that you uploaded keeps the version before the change, up to 20 of them, and the plugin's **Files** tab lists them. Removing the plugin removes its versions too.